**Create Plugin Version (Claude API, organization endpoints)**

Create Plugin Version is an operation among the Claude API's organization endpoints. It adds a version to an organization-owned Plugin, and the caller does this by uploading the new version's files. The HTTP method is POST, and the path names the target Plugin through the `{plugin_id}` placeholder:

```
POST /v1/organizations/plugins/{plugin_id}/versions
```

The same path answers GET for a different operation, List Plugin Versions, so the POST method is what marks a request as the creation of a version.